# Administrator Briefing: Claude Code 2.1.149, 2.1.152 and 2.1.153

**Audience:** administrators who manage MCP servers, plugin marketplaces and telemetry for Claude Code.

**Cloud connectors.** Version 2.1.149 added an Enterprise managed setting named `allowAllClaudeAiMcps`. It loads claude.ai cloud MCP connectors alongside `managed-mcp.json`.

**Plugin suggestions.** Version 2.1.152 added the managed setting `pluginSuggestionMarketplaces`. Admins use it as an allowlist of org marketplaces, and plugins from those marketplaces may be suggested through context-aware tips.

**Marketplace removal.** Also in 2.1.152, `claude plugin marketplace remove` began accepting `--scope user|project|local`. The flag was added for symmetry with `marketplace add`, `install` and `uninstall`.

**Large marketplace repositories.** Plugin marketplace sources of type `github` or `git` gained a `skipLfs` option in 2.1.153. The option skips Git LFS downloads during clone and during update.

**Strict MCP configuration.** Version 2.1.153 changed what `--strict-mcp-config` does to agents. The flag stopped stripping inline `mcpServers` from agent definitions that are passed explicitly, meaning those given through `--agents` or the SDK `agents` option. When a subagent's MCP server is blocked, a visible warning has appeared since this version.

**Telemetry.** The session entrypoint became available as an OpenTelemetry metric attribute, `app.entrypoint`, in 2.1.152. The attribute is opt-in and is turned on with an environment variable:

```bash
OTEL_METRICS_INCLUDE_ENTRYPOINT=true
```

**Points to check after upgrading.** Teams that combine `--strict-mcp-config` with explicitly passed agents should expect those agents to keep their inline servers from 2.1.153 onward. Teams that want `app.entrypoint` in their metrics need to set the variable, since the attribute requires opting in.